**The organization record sent to Anthropic's support vendor**

Anthropic's support vendor receives a record about each organization that uses the Enterprise Admin Console for Claude Desktop, and it arrives whether or not anyone contacts support. Anthropic stores these details as well. The record includes items such as the organization's ID, name, plan, and creation time, plus a count of members and pending invitations. Anthropic sends it when the organization is created, and sends it again at some later events, for example when a person accepts an invitation.